**I expected `content` in a Claude Messages API response to be a string, but it isn't. How do I get all of the text in a shell script?**

`content` is an array of blocks, and each block has a `type`. Collecting the text means iterating over the array and keeping the blocks where `type` equals `"text"`. Assuming the JSON response from `https://api.anthropic.com/v1/messages` is stored in a shell variable named `response`, this `jq` command does it:

```bash
echo "$response" | jq -r '.content[] | select(.type == "text") | .text'
```

Reading left to right, `.content[]` yields each block, `select(.type == "text")` filters to text blocks, and `.text` extracts the string from each. The `-r` flag removes the surrounding JSON quotes.